Archiving a dream affects the dream record and leaves its output memory store alone. In Claude Managed Agents, a dream is a research-preview job that writes a reorganized store from an existing one plus past session transcripts. After being archived, the dream drops out of default list responses, yet a read by ID still returns it. The memory store that it produced is a separate resource, and you manage that store through the Memory Stores API.